Sofia designs themes and ships them in a Claude Code plugin. Her manifest, `.claude-plugin/plugin.json`, has `themes` as a top-level key. The plugin loads, but `claude plugin validate` warns about it, and her CI runs with `--strict`, which turns warnings into failures.

The key belongs inside the `experimental` object, the container for `themes`, `monitors` and `evals`, whose manifest shape may still change. `experimental.themes` takes a path or array of paths to theme files or directories.

```json
{
  "name": "studio-themes",
  "experimental": {
    "themes": "./my-themes/"
  }
}
```

Setting it replaces the default `themes/` scan, so only the listed locations are scanned. A top-level `monitors` key behaves like top-level `themes`: it still loads and draws a validation warning.